An operations manager opens her project in the morning and notices that overnight work finished on a different model than the one she chose. Nobody asked her permission, and she suspects a colleague changed it.

More likely, the app did. Claude Desktop on third-party (3P), from version 20.10192.0, can move work to another model when the original is overloaded, fails, or has been removed from the administrator's model list, such as the one set in `inferenceModels`. The replacement comes from that same list, and the user gets no prompt before the switch.

The scope depends on the cause. Overloads and failures move scheduled task runs, project chats, and the other chats and tasks of projects that have a project chat. A model leaving the list affects chats, tasks, scheduled tasks, projects, and Code sessions.